**Fixed budget or not? Extended thinking on newer Claude models**

A developer adding extended thinking to a Claude API call may expect to pick a number of tokens for the model to think with. That fixed allowance, `budget_tokens`, is the approach for older models. When the target is Sonnet 4.6+, Opus 4.6+, or a Fable / Mythos 5, 5.1 or 5.2 model, the recommendation is to leave the budget out and use adaptive thinking, which a TypeScript SDK request selects with this field:

```typescript
thinking: { type: "adaptive" },
```